The converter at a furniture e-commerce shop reads an email address from every Anthropic security record and crashes on one where a service, not a person, acted.

In Anthropic's mapping of Compliance API Security posture activities to the Open Cybersecurity Schema Framework (OCSF 1.6.0, an open security event schema), the actor's type decides which fields apply:

| `actor.type` | Activity field | OCSF attribute |
| --- | --- | --- |
| `user_actor` | `actor.user_id` | `actor.user.uid` |
| `user_actor` | `actor.email_address` | `actor.user.email_addr` |
| `user_actor` | `actor.ip_address` | `src_endpoint.ip` |
| `user_actor` | `actor.user_agent` | `http_request.user_agent` |
| `system_actor` | `actor.service` | `actor.app_name` |

The fix is to branch on `actor.type`, mapping four fields for a user and one for a system. Two of the user fields land outside the OCSF `actor` object, in `src_endpoint` and `http_request`. Omit any attribute whose field is absent or `null`. OCSF 1.9.0 deprecates `actor.app_name` in favor of `actor.application`, which matters when validating against that version.